An internal auditor is asked by his committee how often employee expenses typically follow company rules, and whether anyone reports doing much better. Anthropic's case study on Brex offers a comparison. It puts the industry standard for expense compliance at around 70% and says Brex customers achieve a 94% compliance rate. The study credits AI-driven anomaly detection, which reviews 100% of transactions and identifies out-of-policy spend at the line-item level, meaning individual items within an expense. Brex, a financial platform for corporate cards and spend management, builds these AI capabilities with Claude in Amazon Bedrock. For his report, the auditor can cite both rates as the case study's figures and note that it ties the higher one to reviewing every transaction.